# Briefing: When the command-development Skill Activates and What It Loads

**Subject.** The command-development skill belongs to plugin-dev, a seven-skill toolkit in Anthropic's anthropics/claude-plugins-official GitHub repository. It guides the creation of Claude Code slash commands, from file format, frontmatter fields, arguments, file references and bash execution through namespacing, plugin features like `${CLAUDE_PLUGIN_ROOT}`, integration with agents, skills and hooks, validation and error handling.

**Triggers.** Claude Code activates the skill when a user asks to "create a slash command", "add a command", "write a custom command" or "define command arguments". Questions about "command frontmatter", YAML configuration or "bash execution in commands" also activate it. So do a need to "organize commands" or use namespacing, a wish to create commands with file references, and a need for command development best practices.

**Loading.** The skill is built on progressive disclosure, meaning that its content sits in layers and Claude loads the references and examples as needed based on the task. There are three layers:

1. SKILL.md (~2,470 words) holds core concepts, common patterns and an overview of plugin features.
2. The references (~13,500 words total) hold detailed specifications.
3. The examples (~6,000 words total) hold complete working commands.

**The reference layer.** Seven files make it up:

| File | Length |
|---|---|
| frontmatter-reference.md | ~1,200 words |
| plugin-features-reference.md | ~1,800 words |
| interactive-commands.md | ~2,500 words |
| advanced-workflows.md | ~1,700 words |
| testing-strategies.md | ~2,200 words |
| documentation-patterns.md | ~2,000 words |
| marketplace-considerations.md | ~2,200 words |